**Making sure the dispatcher sees a stop**

For a stop to count in the openshell-policy reference of anthropics/claude-quickstarts, it has to land in the ledger file that the dispatcher reads, since the stop is only a line in that file. The operator therefore uses the same config as the dispatcher and can check the ledger that the command prints. Even a correctly recorded stop is local: it halts the sandboxes that this host's gateway lists, leaves other hosts' pollers and the agent's cloud-environment sessions untouched, and holds nothing at the Managed Agents API. The command, `agentpolicy stop`, will not run at all without a config.